**Capping tool results while 0.20.0 is on trial**

A library consortium's research agents query a catalog through an MCP server, and some searches return very large record sets. The operator plans to try self-hosted Claude Managed Agents 0.20.0 for a while and wants the option of returning to 0.16.0.

Large results endanger that option. The old limit on a stored result was 100 KiB, while 0.20.0 handles results of up to 8 MiB. After a rollback, a result above the old limit can end its session permanently. For upgrades from 0.16.0 or earlier with agents that use MCP servers, set `mcp.max_result_bytes` to `102400` to keep the 100 KiB limit.

The cap is temporary. Remove it when two conditions hold: the team is sure that it will keep 0.20.0, and the servers have enough memory for results of up to 8 MiB.